Users of a home-renovation estimator like its side panel, which narrates what the agent says between looking up lumber prices and calculating areas. The app is written in Go and is moving from Claude Opus 4.8 to Claude Opus 5.6.

Thinking is always on with Claude Opus 5.6. The Messages API code must therefore handle thinking blocks, which carry the model's reasoning, in every response, and budget for their tokens. Thinking counts toward `max_tokens` (Go: `MaxTokens`), so a low limit can cut off a long turn.

To keep the panel useful, ask for summaries with `display`, spelled `Display` in Go and C# and `display_` in Ruby. Do this whenever an app shows thinking or the text between tool calls.

These steps apply when migrating from Claude Opus 5, 4.8, 4.7, 4.6, 4.5, 4.1, Claude Sonnet 5.5, or Claude Sonnet 5.